Every triage result for an AI use case carries the same labelled fields beneath a work-product header that varies with the user's role, per `## Outputs` in the plugin config:

```
**USE CASE:** [State the use case as you understand it]
**CLASSIFICATION:** [APPROVED / CONDITIONAL / NOT APPROVED]
**Registry match:** [Direct match / Near match — [name] / No match]
**Reasoning:**
**Red lines triggered:** [None / List any that apply]
```

The reasoning field holds 1-3 sentences on why that classification was chosen. This layout is the output template of the use-case-triage skill, part of the ai-governance-legal plugin in anthropics/claude-for-legal.